# Troubleshooting Claude Code on Amazon Bedrock after version 2.1.354

All of these symptoms trace to Claude Code 2.1.354 (December 21, 2026). Run `claude --version` to confirm what is installed.

**Requests fail or hang.** Most Bedrock regions moved to Opus 5.6 and Sonnet 5.6, as did Google Cloud's Agent Platform. An account with no quota for them saw failures or hangs. Set both `ANTHROPIC_DEFAULT_OPUS_MODEL` and `ANTHROPIC_DEFAULT_SONNET_MODEL`. Amazon Bedrock (Mantle), Claude Platform on AWS and Claude Models on Google Cloud (Anthropic managed) behaved differently: they switched to an older Opus or Sonnet when the account lacked the new one.

**The model is still an older one.** The EU, Japan and Australia were held on an older Opus and Sonnet while they had no 5.6 profile. `ANTHROPIC_BEDROCK_REGION_PREFIX=global` moves every model to global profiles.

**A request went to a `global.` profile.** A full model ID such as `claude-opus-5-6` can be routed there when the region has no profile for it. Map the ID to a regional profile in `modelOverrides` to stay in the region.

**The to-do list is gone.** `sonnet` and `opusplan` changed to Sonnet 5.6 in most Bedrock regions (from 4.5) and on Claude Platform on AWS (from 4.6), which turned the list off. `CLAUDE_CODE_ENABLE_TODO_TOOLS=1` keeps it.

**Sessions open in auto mode.** Terminal and VS Code sessions that moved to Sonnet 5.6 on Bedrock began starting in auto mode when no mode was set. Set `disableAutoMode` to `"disable"` to prevent that.

**A request waits much longer.** With betas off, or after a failed stream, Bedrock requests were changed to wait up to 15 minutes and retry less, unless `CLAUDE_CODE_RETRY_WATCHDOG` is set. `CLAUDE_STREAM_IDLE_TIMEOUT_MS=300000` reverses this.